For two seasons, a ski resort's lift-pass agent has called the Claude API through the C# SDK's beta namespace, passing `computer-use-2025-11-24` in `Betas` so that Claude could drive a desktop. The developer is now adopting `computer_toolset_20260801`, the newer form of the computer use tool, and goes looking for a new flag to put in that slot.

There is none, because the toolset works without a beta header. He removes `Betas` and makes the Messages API call on the standard client instead of the beta namespace. Raw HTTP callers delete `anthropic-beta: computer-use-2025-11-24`, or `anthropic-beta: computer-use-2025-01-24` if they used the older version. The SDK option to remove is spelled differently by language: `Betas` in C# and Go, `.addBeta()` in Java, `.add_beta()` in Rust, and `betas` elsewhere. This removal is one of ten migration changes that are made together.